A context edit on Claude Platform is one of two operations: tool use clearing, which drops old tool results, or thinking clearing, which manages thinking blocks from earlier turns. Both are applied in real time. That detail accompanies the zero data retention (ZDR) status of context editing, the beta feature that performs these edits. The status is eligible, and restrictions apply to Covered Models. The real-time behavior holds equally for either kind of edit.